Halfway through an overnight job that tags thousands of museum catalog entries, a digital archivist's script starts receiving 429 errors from the Claude API. By morning he is worried that his organization has been allowed too little capacity for the project, and he isn't sure where to start looking.

The first stop is Settings > Limits, which shows the organization's usage tier. That tier is what sets the rate limit for a Claude API organization, so it tells him where the museum currently stands between Tier 1 and Tier 4. A low tier can change: it increases automatically as the organization reaches certain thresholds while using the API. For more information he can read the Rate limits page in the Claude docs, and if the museum is interested in custom rate limits, he can contact Anthropic's Sales team.